Two Python classes, one for accepted orders and one for rejected orders, describe the replies of a print-on-demand shop. They differ only in whether a list of problems is present, and the developer would rather give Claude a single shape.

Structured outputs on Claude Platform make Claude's response follow a JSON schema sent with the request, and a Pydantic model used for them can declare an optional list field whose default is `None`:

```python
from pydantic import BaseModel


class APIError(BaseModel):
    code: str
    detail: str


class OrderReply(BaseModel):
    status: str
    errors: list[APIError] | None = None
```

The annotation `list[APIError] | None = None` lets `errors` hold either a list of `APIError` entries, each with a `code` and a `detail`, or `None`. The shop passes `output_format=OrderReply` to `client.messages.parse` in the Anthropic Python SDK, using a supported model such as `claude-opus-5-6`, and finds the result in `response.parsed_output`.